Three good scores sit in a notebook for a Claude-powered email-drafting assistant: one from picking the model, one from tuning the prompt, one from lowering effort. The developer is tempted to combine them into a savings figure.

Sequential selections, each made on the data that chose it, overstate the combined win. A cost-reduction search ends instead with a joint confirm of the full (model, prompt, effort) configuration.

It runs after the prompt climb and after any cheaper cell has been promoted by the re-probe. The developer re-samples effort around the chosen point at n>=3, registers that run in advance as the confirm, and uses held-out cases if any exist. Its result is the number to report, and the per-round selection scores stay out of the headline.